**Do I have to restart my agent whenever the customer's token changes?**

*I assumed environment variables were the only way to pass a Linked billing access token, which means restarting a long-running sandboxed agent about every hour. Is there something better?*

There is a file-based option. The Anthropic SDK, Claude Code, and the Claude Agent SDK can all read a customer's OAuth access token from a credentials file that belongs to a configuration profile.

Your back end refreshes the customer's tokens and writes each new access token to that file. The SDK picks up the newly written token with no restart, which suits a credential that lasts at most 1 hour. Linked billing relies on Claude Platform OAuth, which is in beta.